While debugging an online chess club's video rooms, a volunteer programmer sees the numbers 0, 2 and 4 in his logs where he expected resolution names. He needs to know which picture sharpness each number stands for.

Those are values of the `VideoQuality` enum, the set of named quality levels in the Zoom Video SDK for Web. The Zoom plugin's video-rendering guide, in Anthropic's `knowledge-work-plugins` repository, lists five of them:

```typescript
import { VideoQuality } from '@zoom/videosdk';

VideoQuality.Video_90P   // 0 - Thumbnail
VideoQuality.Video_180P  // 1 - Low quality
VideoQuality.Video_360P  // 2 - Standard (recommended default)
VideoQuality.Video_720P  // 3 - HD
VideoQuality.Video_1080P // 4 - Full HD (requires webrtc mode)
```

His 0 is therefore a thumbnail, his 2 is standard quality and his 4 is Full HD. The top level carries a condition: it requires webrtc mode. One of these values is passed as the second argument to `stream.attachVideo()`.